Code Review in Claude Code can skip a review even when some money remains, if the remaining budget or balance falls below what a single review is expected to cost. Adding usage credits or raising the limit is the remedy, and an Owner is the one to ask. The comment Claude leaves on the pull request marks this cause with the words "is too low to start another review".